Physics students on a practice site may let the assistant use a calculator during warm-up problems, but not once the timed quiz begins in the same chat. The developer's approach was to leave the calculator out of the `tools` list from that point on. Claude Sonnet 5.6 sometimes asked for it anyway.

Claude Platform has a dedicated mechanism for this: the `tool_removal` block, which is in beta. Sending that block when the quiz starts is the way to remove a tool from a running conversation.

Omitting the tool has two problems on Claude Sonnet 5.6. Dropping a tool from the request mid-conversation counts as an edit to earlier turns, and such edits return errors by default. Even in cases where no error comes back, Claude Sonnet 5.6 might keep calling the missing tool. The developer should replace the omission with a `tool_removal` block.